Nadia, an office administrator at a consulting firm, exported a list of who received access to shared Claude resources. The email column is blank for nearly all her coworkers yet filled in for a few freelancers, and she thinks the export is broken.

The export matches how the Claude Compliance API behaves. On the `role_assignment_granted` and `role_assignment_revoked` activities in the `GET /v1/compliance/activities` feed, `target_email` holds an address in two cases: the person is an invitee identified by email address, or the person is an account outside the organization. For members and groups the field is absent or `null`.

To identify a coworker or a group, Nadia uses `target_id`, which is a user ID for a member and a group ID for a group, together with `target_type`, which names the kind of grantee.